Get Skill Version is a Claude API endpoint that retrieves one version of a skill. It uses the GET method and takes two path parameters: `skill_id`, which identifies the skill, and `version`, which identifies the version of that skill to retrieve.

```
GET /v1/skills/{skill_id}/versions/{version}
```

Delete Skill Version has the same path but is called with the DELETE method.